**Q: I never committed the eval when we built it. After six rounds of `/claude-api hillclimb`, have my options changed?**

The options are the same three you had after building the eval: commit the eval, commit the eval plus its transcripts, or commit nothing. What has changed is the volume. The eval and flow directory now holds multiple rounds, so get fresh file and size counts before deciding, and don't rely on figures from before the loop.

The recommended choice is to commit the eval. The change going into your pull request is only half the value of the work. The other half is being able to re-baseline your Claude app on the next model, measuring a new starting score, without rebuilding the eval.